# Code review: a check script for a Docker Compose MCP tunnel

Tomás proposed this bash check for his team's MCP tunnel in Claude Enterprise. It is meant to run on the Docker Compose host after a member asks Claude, in claude.ai, to use a tool from the tunnel's custom connector.

```bash
docker compose logs mcp-proxy | grep -q "request completed" && echo "tunnel OK"
```

**Comment 1: the time window is missing.** As written, the command searches the whole log of `mcp-proxy`, the proxy in the tunnel stack, so an old request would count as a pass. Add `--since 2m`, which shows only the last 2 minutes. The cost of that option is a deadline: whoever runs the check must do it within 2 minutes of the tool call.

**Comment 2: `-q` hides the fields that matter.** A `request completed` line says which connector it belongs to in `request_host`, which holds the connector's hostname. It reports the MCP server's response in `status`. With the output suppressed, a request for a different connector would pass the check.

**Comment 3: a completed request isn't always a successful one.** The tunnel works when the line at the time of the call has `status` `200` or `202`. The script prints "tunnel OK" for every status.

**Comment 4: silence needs a next step.** When the call leaves no line at all, the script prints nothing. A missing line and an unexpected status for the call mean the same thing: the tunnel isn't verified, and someone must find where the request failed.

The reviewers agreed on this replacement, with a person reading `request_host` and `status` in the output:

```bash
docker compose logs --since 2m mcp-proxy | grep "request completed"
```